**What does the Workflow tool in Anthropic's orchestration mode example take as input?**

It takes a single required property, `subtasks`, which is an array of strings. Orchestration mode is a session-level switch that you build on the Claude API so that the model fans work out to parallel subagents by default, and `Workflow` is the custom tool behind that fan-out. It breaks a large task into independent pieces, runs each as a parallel agent, and gathers what they return. Every string in the array is one independent subtask prompt. In the Python version, the tool's `input_schema` is:

```python
{
    "type": "object",
    "properties": {
        "subtasks": {
            "type": "array",
            "items": {"type": "string"},
            "description": "Independent subtask prompts to run as parallel agents",
        }
    },
    "required": ["subtasks"],
}
```